Finding and highlighting text on a page, scrolling to a particular element or in a chosen direction, taking a screenshot, and capturing a zoomed region are all things Claude can do in Anthropic's Playwright-based browser demo. It can also interact with an element identified either by coordinates or by `ref`, an element reference. These features, named page search, smart scrolling, visual capture and element targeting, belong to the custom browser tool of `browser-use-demo` in the `claude-quickstarts` repository.